**Q: Where do the logins live when an Anthropic sales rep lets agents into his email and Salesforce?**

In the setup that Shahboz Ibragimov described on October 16, 2026, they live in managed vaults in Claude Managed Agents (beta), Anthropic's managed agent infrastructure on the Claude Platform. Ibragimov, a business development representative on Anthropic's Japan team, runs a fleet of scheduled agents called the Nakama, "the crew." The agents have access to his email and the company's Salesforce records. He wanted that access under control because the email holds customer conversations and Salesforce holds company records. A vault protects the credentials that an agent uses to log in to an outside service.